**The Scheduled tasks toggle in Organization settings > Capabilities**

The **Scheduled tasks** toggle in **Organization settings > Capabilities** lets a Claude Enterprise admin keep scheduled tasks on users' computers when migrating Claude Desktop from a cloud provider. It has to be turned off before users first sign in to Claude Enterprise. With it off, members can't use tasks that run in the cloud on a schedule or from a webhook, from either Claude or Claude Code. Turning it off later has a different result: tasks that have already moved stop running, and their copies on the computers remain paused.